A team that wants Claude inside its Slack workspace gets that from the product called Claude Tag. Working with it means knowing where to give it tasks and how to steer it or correct it. Claude Academy devotes 2.5 hours to those questions, in 11 lessons and 1 quiz, under the course title "Introduction to Claude Tag".